**Setting up card autopay on a sales-assisted Claude Enterprise plan**

*I assumed I could save a card under Organization settings > Billing and have our Claude Enterprise invoices pay themselves. We bought through a sales rep. Where's the switch?*

There isn't one for you on that page. The payment method settings in Organization settings > Billing apply only to self-serve Enterprise plans, and yours is sales-assisted. To get future invoices charged to a card automatically, contact your Anthropic account manager, who arranges it with Anthropic's billing team.

Be aware that the timing changes. Once automatic payment is in place, the card is charged on the invoice date, not at the end of your payment term, so the money leaves earlier than it would if you waited out the term.